**Q: Do Slack DMs with Claude show up in per-user cost?**

Some of them do. Claude Tag is Claude in Slack, and its one-to-one direct messages are included in the legacy `GET /v1/organizations/analytics/user_cost_report` endpoint under the product value `claude-tag`. The condition is that the member has connected a Claude account. DMs from members without a connected account are not in this report, and Claude Tag usage in Slack channels is left out too, because the report covers only cost attributed to a user account.

Grouping by product makes the `claude-tag` rows visible:

```
GET /v1/organizations/analytics/user_cost_report?starting_at=2026-03-01T00:00:00Z&group_by[]=product
```

The call requires a Claude Enterprise plan and an API key with the `read:analytics` scope.